Slow responses from a Claude API application prompt very different requests. One engineer wants a single idea tested, another wants to know whether fast mode is worth it, a third needs only links, and a fourth is leaving for two hours and names a spending cap. Someone else may have a goal at a given percentile, or may simply want the thing faster. All of these go to the same place: the words are written after `/claude-api latency-optimize`, which also runs with nothing after it.